**List API Keys and List Workspaces as ID lookups**

List API Keys and List Workspaces are the Claude Platform endpoints for looking up an organization's API key IDs and workspace IDs. Filters in the beta Usage and Cost Analytics API take these IDs: `api_key_ids` accepts values such as `apikey_01Rj2N8SVvo6BePZj99NhmiT`, and `workspace_ids` accepts values such as `wrkspc_01JwQvzr7rXLA5AGx3HKfFUJ`. The same IDs can also be found in the Claude Console.